**With Zoom's Windows Meeting SDK, I assumed raw video capture means picking whoever is first in the participant list. Is that the only option?**

No. The sample code in the Zoom plugin's Windows raw video capture guide does take the first participant, but the guide names four ways to choose whose video you capture. To get everyone, loop through the participant list and subscribe to each user. For the active speaker, use `IMeetingVideoController()->GetActiveVideoUserID()`. Your own user ID comes from `IMeetingParticipantsController()->GetMySelfUser()->GetUserID()`. And if you want one particular person, loop over the participants and match on the value of `GetUserName()`. The Zoom plugin is a partner-built plugin in Anthropic's knowledge-work-plugins repository.